A web developer evaluating hosts for the webhook-demo agent from anthropics/claude-quickstarts asked what the assistant is supposed to do if the host gives it no command line. The same agent runs on several providers, and its system prompt in `agents/webhook-demo.md` plans for this case:

```
Some hosts provide no shell. If bash reports that it is not
available, do the work with read, write, edit, glob, and grep.
```

The agent, configured with `claude-opus-5-5`, is instructed to fall back to five tools when bash reports that it is not available: read, write, edit, glob and grep. To adjust that instruction, he edits the text below the file's frontmatter and runs `ant apply` again, which publishes a new version of the same agent.